**Porting Claude Tag API code between SDKs. Java and PHP spell the settings the same, right?**

Nearly, with one trap. For the Claude Tag API (beta, Claude Enterprise only), the Java and PHP SDKs agree on `guestPolicy` for `guest_policy` and `replyMode` for `reply_mode`. They disagree on `environment_id`: Java writes `environmentId`, while PHP writes `environmentID` with a capital D.

C# and Go share one set of capitalized names for all six settings: `Enabled`, `Instructions`, `Model`, `EnvironmentID`, `GuestPolicy` and `ReplyMode`. When you port from Java to PHP, C# or Go, check the environment setting's `Id` versus `ID` ending.